Sofia, a contracts manager, has a few minutes before a meeting and wants to know what she will be asked before getting suggestions on which community legal skills to install. The Legal Builder Hub plugin's cold-start interview, started with `/legal-builder-hub:cold-start-interview`, builds her practice profile from five questions.

The first covers practice area: in-house or firm, and commercial, privacy, product, employment, litigation, M&A or something else. The second asks about industry, and the third about team size. The fourth is "What's the thing you do most?", with examples such as contract review, compliance, launch reviews, deal support or brief writing. The fifth covers tooling comfort, meaning whether she writes her own skills, edits what is installed, or wants things to work out of the box. The skill then tells Claude to map the profile to registry skills and recommend a starter pack, a first set of skills to install.